A run time whose unit is in doubt stays out of comparisons and hours figures in the claude-for-manufacturing plugin until the plant states the unit; meanwhile it is reported in the unit it was recorded in. The consolidated dataset contract triggers this when `run_time_unit` is `undeclared` or when `time_unit_flag` has a value, such as:

```
"routing in min, actuals in h - not converted"
```

A routing can also be unusable because it belongs to another revision than the one being quoted. It can appear as superseded, though no price may come from it, and its `routing_mismatch` reads `revision_mismatch`.